`references/prospect-guide.md` is the reference file listed by the prospect skill in the Common Room plugin, a partner-built plugin in Anthropic's knowledge-work-plugins GitHub repository. It covers four topics: filter types, signal-based sorting, object type distinctions and list-building strategies. The prospect skill itself builds targeted account or contact lists with Common Room's Prospector, and this is the only file named under its "Reference Files" heading.